Decisions and blockers that come up in recent team discussions can be brought into a status report when a chat connector is connected, and Claude is then also meant to offer to post the completed report to a channel. Key meetings and decisions from the reporting period can be referenced when a calendar connector is connected. Both sets of conditional instructions come from status-report, a skill in Anthropic's Operations plugin.